Orchestrating multiple agents with Claude Managed Agents on Amazon Bedrock is limited to one type, `coordinator`; every other orchestration type makes the request fail with a 400 error. A coordinator block contains an `agents` list, as in the example below with its single `self` entry. Terraform users set this through the `multiagent` argument of the Anthropic provider's `anthropic_beta_bedrock_agent` resource.

```terraform
multiagent = { coordinator = { agents = [{ self = {} }] } }
```